**Q: I keep a personal `~/CLAUDE.md`. My understanding is that privacy-legal setup ignores it and builds the profile from scratch. Correct?**

Correct. The cold-start-interview skill in the privacy-legal plugin (anthropics/claude-for-legal) instructs Claude to populate the practice profile only from your typed answers and the three seed documents: your privacy policy, your DPA (data processing agreement) template and one reference PIA (privacy impact assessment). It is told not to read `~/CLAUDE.md`, your personal Claude history or other conversations, and not to pull practice facts from ambient context.

There is one case that involves a question to you. When something relevant is already visible in the current conversation, such as a company name you mentioned earlier, the skill has Claude ask before using it. Personal information enters the configuration only if you type it or approve it.